claude.ai is where a Bundle's contents get changed when the Claude Tag API (beta, Claude Enterprise organizations only) can't change them. There, organization owners and Claude Tag admins create, edit, and delete Bundles, except that deleting a Bundle applied by a channel rule, which matches channels by name, takes an organization owner. Channel managers and on-call members have a narrower role: limited changes, and only to some Bundles.